Giving the agent its task and returning a custom tool's output use one and the same method in Claude Managed Agents (beta). The event's `type` tells them apart, `user.message` for the first and `user.custom_tool_result` for the second, and both wrap their text in a `content` list of blocks like `{"type": "text", "text": ...}`. The method is `client.beta.sessions.events.send`, which in Python takes the session ID plus `events=[...]`. Sending a task in TypeScript:

```typescript
await client.beta.sessions.events.send(session.id, {
  events: [{ type: "user.message", content: [{ type: "text", text: task }] }],
});
```